Greg works in accounting and wants to try a beginner course in Claude Academy on his own time, without it appearing in front of his boss. His company uses Claude too, so he isn't sure whose eyes land on his progress.

What decides it is the account the course counts toward. An employer sees a learner's Claude Academy data in three cases only: the learner enrolled in a course while signed in with the company's Claude organization, imported history from Skilljar (Anthropic's old course site) while signed in that way, or later moved a course into the organization.

If Greg enrolls while signed in with his personal Claude account and doesn't move the course, no organization can see it.